Maximum effort and disabled thinking do not go together on the current Haiku. With Claude Haiku 5.5, `{type: "disabled"}` for `thinking` is valid while effort stays at `high` or lower, a range that includes the default of `medium`. The full `effort` scale extends from `low` up to `max`. When thinking is left on, which is the default, it runs in adaptive mode, since Claude Haiku 5.5 has no other thinking mode.